**The eligibility exception in non-promptable offerings**

In a non-promptable offering, your product, rather than the end customer (your own customer), determines what Claude can be used for. When such an offering uses Enterprise Frontier Safeguards (EFS) on Claude Platform, you can serve all of its end customers. Eligibility is required only of those who store their own safety data and review their own Safety Cases. This rule is specific to EFS on Claude Platform. EFS on a cloud platform, including Claude Platform on AWS, and zero data retention (ZDR) are treated separately.